An agent configuration for Claude Managed Agents (beta) that uses the `multiagent_20261001` type, or that depends on consulting an advisor model, doesn't carry over to every platform. One platform offers neither and accepts `coordinator` as the sole type for the `multiagent` block, which means an agent there can't start workflow runs or define subagents itself. That platform is Amazon Bedrock.